Nothing can fail verification if nothing is submitted for it. Two kinds of Claude API request fit that description when testing for preserved-thinking breaks on a model like Claude Mythos 5.2. One comes from an application that removes `thinking` blocks from the history before each call. The other has no earlier assistant turn to draw from. A clean outcome on either says nothing about history edits, whether the cause is stripped thinking or simply being the conversation's first request.